An organization on Anthropic's legacy zero data retention (Legacy ZDR) has a step to complete before it can put a customer-managed encryption key (CMEK) on a workspace: change that workspace to **Standard data retention**. Keys attach only where data is retained. Skipping the change gets the attachment refused, with this message:

```text
CMEK keys can only be attached to workspaces in this organization that have inference data retention enabled.
```